**Default size of the completion executor**

The default completion executor in the Anthropic Java SDK, which starts async Claude API requests, processes responses and runs chained callbacks such as `thenApply`, has up to 64 threads. When all 64 are busy, for example with callbacks that block, work runs on the thread that submits it. That can block the thread that made the call or one of the HTTP client's threads.